Tightening a spend limit that turned out too generous is supported in Claude Managed Agents under the `managed-agents-2026-04-01` beta. Take a session capped at $40.00 that has used $12.00 at list prices. A new cap of $20.00 is valid, a new cap of $60.00 is valid too, and $10.00 is not, because the cap has to exceed what was consumed. The update is a `POST` to `https://api.anthropic.com/v1/sessions/$SESSION_ID` with a `budget` whose `max_list_cost` holds the new amount in cents:

```json
{ "budget": { "type": "limit", "max_list_cost": { "amount": "2000", "currency": "USD" } } }
```